Weeks after his company finished talks with Anthropic about not storing API prompts and responses, a DevOps engineer named Tomás still had no first-hand proof that anything had changed. He had been relying on a forwarded email and wanted to verify it himself.

The arrangement is zero data retention (ZDR), and Claude Platform shows its status directly. Tomás can go to Settings > Privacy Controls > Data retention period on his Claude Platform account to confirm that ZDR is applied. Because Anthropic applies ZDR organization by organization, the check is worth repeating for any other organization his company runs. If the setting does not show what he expects, Anthropic's Sales Team handles zero data retention questions. A confirmed ZDR status still carries its exceptions, including retained User Safety classifier results.